**Management asked whether a recurring certificate review for our Claude Enterprise MCP tunnel is really needed, given that Compliance API alerting is live. What do I tell them, and what would the review involve?**

Tell them to keep it, because alerts shouldn't be your only check. Run the review after setup and then on a schedule. It has three steps:

1. Print the certificate authority (CA) fingerprint of each install of the tunnel to list the CAs in use.
2. Compare those fingerprints with **Certificates** on the tunnel's page in **Organization settings > Tunnels**.
3. Resolve any listed CA that nobody can account for, working with an Owner.

An added CA stays trusted until an Owner revokes it, and Anthropic sends no email about the change.